The **Name** and **Billing account** fields that a tenant administrator fills in when adding a Claude for Government organization both have follow-up cases that go through Anthropic. Renaming the organization afterward means contacting Anthropic. So does changing its billing account later. The same is true when the billing account needed for a new organization isn't among those listed. A billing account is the credit and seat pool that funds an organization.